The Linear × Claude Managed Agents quickstart is a sample project in the `managed-agents/linear` directory of the anthropics/claude-quickstarts GitHub repository. It connects the Linear issue tracker to a Claude Managed Agent, which is an agent that Anthropic runs on the developer's behalf. A user can `@mention` the agent in a Linear issue or assign the issue to it. In both cases the agent's reply comes back as a comment on that issue.